To tell whether a Claude Messages API request falls under the data handling terms for slow calls that stay open, look for either of two things: use of the wait tool, or a tool result with `status: "running"`. One is enough on `/v1/messages`. For such a request, HIPAA eligibility is absent. Zero data retention (ZDR) eligibility is present, but Covered Models have restrictions and a message thread isn't ZDR eligible. These are the terms for the feature named async tools.